A cardiologist reviewing a draft drug protocol finds only the words "heart tracing performed." He cannot tell when it happens, who reads it or why it is taken.

For electrocardiograms (EKGs), Section 8.2 of the clinical trial protocol template in the anthropics/healthcare clinical-trial-protocol skill sets out what the text should say. It specifies whether the EKG is for screening purposes only, and it gives any specific collection and interpretation instructions, such as time points relative to dosing with the study intervention or to other evaluations.

The rest depends on where the tracing is read. With a central laboratory, the protocol summarizes instructions for collection (for example, equipment), transmission and archiving of the data, and these are further outlined in the MOP, the study's separate document for detail. With local reading, the protocol states how EKGs are handled, the format (for example, digital or paper) and instructions for local review.